How does a Go string become something that a user says to Claude? With the Claude API Go SDK it passes through two layers. The text is first turned into a content block, and the block is then placed in a message with the user role. The inner helper is `anthropic.NewTextBlock` and the outer one is `anthropic.NewUserMessage`. The result belongs in a slice of type `[]anthropic.MessageParam`, which is assigned to `Messages` in `anthropic.MessageNewParams`.

```go
turn := anthropic.NewUserMessage(anthropic.NewTextBlock("What is the capital of France?"))
params := anthropic.MessageNewParams{
    Model:     "claude-opus-5-6",
    MaxTokens: 16000,
    Messages:  []anthropic.MessageParam{turn},
}
```